**If the same Claude user keeps infringing my work, does Anthropic ever do anything to their account?**

It can. When Anthropic acts on copyright infringement notices about people using Claude, its response may include restricting or terminating the accounts of repeat infringers. Two qualifiers matter here. Account restriction or termination is something the action *may* include, and it applies *in appropriate circumstances*, so it is not a guaranteed result of any given notice. Anthropic takes these steps as part of its action under the U.S. Digital Millennium Copyright Act (DMCA) or applicable local copyright laws, as well as the EU Digital Services Act.